**Reading a `git` settings block line by line**

The settings file of a self-hosted Claude Managed Agents server determines which Git hosts agents reach and which branches they may push to. Consider this block:

```yaml
git:
  allowed_hostnames:
    - github.com
    - git.example.com
  private_hostnames:
    - git.example.com
  allowed_push_refs:
    - refs/heads/agent/
```

**`allowed_hostnames`** is the list of hosts that sessions can clone from and push to. A host missing from it is unusable.

**`private_hostnames`** repeats `git.example.com` because, in this example, that name resolves to a private address and the operator controls its DNS records. The entry carries no port, and it comes in addition to the `allowed_hostnames` entry. Had someone else controlled the records, the operator would use the host's IP address in `allowed_hostnames` and in repository URLs.

**`allowed_push_refs`** turns on writing. With the key present, agents can push to the branches it lists. Delete the key and access becomes read-only.

**`refs/heads/agent/`** ends in a slash, and that final character makes the entry cover every branch under it. A push to `agent/fix-tests` is allowed. A push to `main` is not.

One risk is invisible in the file. Agents can force push to any allowed branch, and a force push can erase that branch's history. Since the slash widens the entry to everything under `agent/`, it widens this exposure equally. No key in the block prevents it: only the Git host can block a force push, so important branches need protection there.

Saving the file is not the last step. After any edit, apply the change.